**Q: Once telemetry is flowing from Claude Code cloud sessions, what extra setup do I need to filter a dashboard by session or by organization?**

None by default. Metrics and events from a Claude Code cloud session already carry the standard attributes, the labels shared by all of Claude Code's OpenTelemetry metrics and events. Three matter for your case: `session.id`, `ccr.session.id` and `organization.id`. Use `organization.id`, the organization UUID when authenticated, for organization filters, and prefer `ccr.session.id` for separating one cloud session from another. Both session attributes are controlled by `OTEL_METRICS_INCLUDE_SESSION_ID`, which defaults to true, so filtering by session works unless someone has turned that off.